**I allowed api.anthropic.com and my key is valid. Shouldn't the call go through?**

*I added the host to my sandbox's allowlist in Claude Managed Agents, so I assumed Claude API calls were fine.*

Allowing the host only lets the request arrive. In Claude Managed Agents (beta), the Claude API restrictions for cloud sandboxes with `limited` networking apply under two conditions together: `allowed_hosts` lets code in the sandbox reach `api.anthropic.com`, and that code calls the Claude API. The setting is spelled `allowedHosts` in Java and PHP, and `AllowedHosts` in C# and Go. A valid key plus an allowed host therefore doesn't guarantee acceptance. For example, a Messages API call using a valid key from your company's second Claude organization can fail with a 403 error.